When someone asks for a smaller Slack GIF, the file can be cut down by dropping from 20 FPS to 10 or shortening it, by passing `num_colors=48` rather than 128, by using 128x128 in place of 480x480, by setting `remove_duplicates=True` in the builder's `save()` call, or by turning on the auto-optimizing emoji mode with `optimize_for_emoji=True`. Anthropic's slack-gif-creator skill reserves these five strategies for such a request and instructs Claude to apply a few of them.